**Q: I gave our finance lead billing rights through a custom role on Claude Enterprise, but she's an Admin and nothing changed. Did I miss something?**

Yes, her role type is the blocker. On Claude Enterprise plans, a custom role can grant admin permissions, which open specific administrative areas such as billing or privacy without making the person an Owner. Those permissions apply only to members whose role is set to "Custom." Anyone with the built-in User, Admin, Owner, or Primary Owner role keeps exactly the access that built-in role grants.

To make the billing permission count, put her in a group assigned to the custom role and set her role to "Custom." Her access is then governed entirely by the custom roles assigned to her groups.